Elena, a data engineer, has used another AI assistant for months and has downloaded everything it remembered about her work. She wants to bring that history into her team's shared memory and asks whether the new tool can pull it over directly.

KoalaFix, a shared-memory connector in the Claude marketplace, does not fetch memory exports from other services. Elena can paste the export herself, and a memory export pasted from another assistant is saved as a private note. She then has three ways to manage it. Searching her private memory finds it. Retiring it hides it. Erasing the original deletes it along with any team copies. Retiring and erasing notes are both actions of KoalaFix's `settle` tool, and erasing removes a note for good.